**Which page to request after being rate limited mid-listing**

Picture a job that has read three pages from a Claude Compliance API list and is rate limited while asking for the fourth. Nothing from page four arrived, because the failed request carried no data. The job's position therefore has not changed: the cursor from page three, the last success, remains the correct one for the retry. The rule for any Compliance API 429 is to leave the pagination cursor unadvanced.